**Ultrareview diff size limits**

Ultrareview, the research preview cloud review that Claude Code runs with `/code-review ultra`, inspects the diff before doing any review work. By default a branch review may contain at most 500 changed files and 8,000 changed lines, although those values can change. An oversized branch diff is refused with a message giving the limits currently in effect, your diff's size, and the files with the most changed lines. An oversized pull request is refused too, and that message reports file and line counts without the per-file breakdown.